**`iss` and `aud`: two exact-match checks**

`iss` (issuer) and `aud` (audience) are JWT claims that Workload Identity Federation on Claude Platform matches exactly. `iss` has to equal the registered `issuer_url` byte for byte, with scheme, port and any trailing slash counted; a single differing character fails verification. `aud` has to contain the federation rule's `audience` value as an exact match. If `aud` is an array, one of its elements must be that exact value.